**Choosing which window the new cap covers**

Dmitri manages a research lab's Claude organization. A postdoc ran out of spending room for the week, and Dmitri is unsure whether his approval script has to say which time window the new cap covers.

It doesn't have to. The Claude API's beta Approve Spend Limit Increase Request endpoint (`POST /v1/organizations/spend_limit_increase_requests/{spend_limit_increase_request_id}/approve`) takes an optional `period` body parameter, the window over which a limit resets. It accepts `"daily"`, `"weekly"` or `"monthly"`. When Dmitri omits it, `period` defaults to the period the member was blocked on, so the postdoc who was blocked on the weekly period gets a weekly limit. To write the limit for a specific window, he names it in the body:

```json
{
  "amount": "50000",
  "period": "monthly"
}
```